**Readiness checklist: preparing to sign out Claude Enterprise members in an incident**

Security teams can work through this list during a quiet week. It prepares for the Admin API's beta endpoint `POST /v1/organizations/users/{user_id}/sign_out`, which signs a member out of Claude on all browsers and devices while leaving them in the organization.

1. **Agree on the triggers.** A lost or stolen device, a security incident, and an account under investigation ahead of a removal decision are the intended cases.
2. **Brief responders on reach.** The sign-out applies to the person's entire Claude account, including sessions in other organizations and on an individual plan.
3. **Create keys now.** The endpoint needs an Enterprise Admin API key with `write:members`. Such a key is valid only in the organization that created it, so ask the primary owner of each linked organization for a separate key.
4. **Add `read:members` to each key.** With that scope, the same key can look members up by email address.
5. **Test the read path.** Call `GET /v1/organizations/users`, which needs `read:members` and lists members starting with the most recently added.
6. **Check the tooling version.** The SDK and the `ant` CLI attach the header `anthropic-beta: admin-user-sign-out-2026-10-08` themselves. If the installed version lacks the endpoint, script the call over HTTP with that header. Omitting it produces a 400 whose message names the value.
7. **Record the fallback.** With no key available, an owner can choose **Sign out everywhere** on the Members page of claude.ai organization settings. It ends the same sessions, trusted devices and OAuth tokens, and removes the same push-notification registrations.
8. **Cover the owner's own account.** An owner can't apply that action to themselves. They sign out their own sessions from their account settings in claude.ai.